Overriding a scenario or a parameter from the command line has to be possible in the Clinical Trial Forecast skill's simulation code. The flag `--scenario <id>` names a scenario, while `--set <param_id>=<value>` assigns a value to a parameter. The code is also restricted in what it may import: nothing beyond the Python standard library, scipy and numpy. Both requirements appear in the skill's simulation brief (`prompts/sim_brief.md` in anthropics/life-sciences), and they apply to the deliverable named `simulate.py`.